**Telling which Claude Code hook requested confirmation**

When a permission prompt in Claude Code comes from a `PreToolUse` hook's `"ask"` decision, the prompt itself identifies where that hook was configured. A hook declared in a skill's frontmatter shows up as `[skill]`. One supplied by a plugin shows up as `[plugin:<name>]`. Hooks from agent frontmatter have no label of their own; they share one with hooks from any settings file, and that label is `[settings]`.